**Will `str_replace` tolerate a slightly different indent?**

*Long-time Python dev, new to Claude's text editor tool. If the `old_str` Claude sends has three leading spaces and my file has four plus a trailing colon, should my code be lenient and find the closest line?*

Don't go looking for the closest line. In the text editor tool (`str_replace_based_edit_tool`, type `text_editor_20250728` for Claude 4 and later models), the `str_replace` command needs the old text to match the file's contents exactly. The tool runs client-side, in your environment, so enforcing this falls to your application. Count how often `old_str` occurs in the file and make the edit only when the count is exactly one. For zero matches or several, leave the file alone and send Claude an appropriate error message, which avoids unintended edits.